Taylor McCaslin, Product Lead for AI and ML Tech at GitLab, was quoted in Anthropic's September 10, 2024 Claude Enterprise announcement. McCaslin said: "Claude offers our team members a tool that feels like an extension of their work and expertise, allowing us to take on more complex tasks and deliver greater impact while ensuring GitLab's IP remains private and protected."